# How to connect and verify the Claude Tag gateway sample

The GitHub repository anthropics/claude-tag-wif-gateway-sample holds an unmaintained reference gateway for Claude Tag's Federated cloud access, a public beta feature. The gateway validates the identity token Anthropic attaches to each request and maps the token's subject, which identifies one agent, to a principal in your own system.

1. Go to Claude Tag admin settings at `claude.ai/admin-settings/claude-tag` and open **Federated cloud access**.
2. In the **Gateways** section, click **Connect a gateway** and type the address into **Gateway address**.
3. Select **This gateway checks that each token's subject belongs to your organization**, but only if the gateway rejects every subject outside your organization. The sample achieves this with its `principals` and `organization_principals` mappings. Leave the optional `channel_principals` mapping commented out, as the example config ships it, since it accepts a matching channel ID from any organization.
4. Click **Run check and connect**. A pass registers the gateway and does no more than that.
5. Add the gateway to an Access bundle attached to the scope of the channels that should use it.
6. Name the gateway's address in that scope's custom instructions. The README's example, with a placeholder address, reads: "Internal APIs are behind https://gateway.example.com. Call GET /list-services there to see what is available."
7. Start a new thread in a channel under that scope and ask: "@Claude call GET /list-services on https://gateway.example.com and tell me what it returns".
8. Read the gateway's authorization log and confirm that it shows an accepted token whose subject mapped to the expected principal.

This live test exercises the accepted path. The sample's test suite is what covers rejection of wrong audiences, issuers, signatures and expired tokens.